**Q: Which Bedrock permissions does the Claude Office add-in's role get, and on what resources?**

Two actions on two resource patterns. The Bedrock setup in the claude-for-msft-365-install plugin attaches a policy named `BedrockInvoke` to the `ClaudeBedrockAccess` role. It allows `bedrock:InvokeModel` and `bedrock:InvokeModelWithResponseStream` on foundation models matching `anthropic.*` and on your account's inference profiles matching `us.anthropic.*`:

```bash
aws iam put-role-policy --role-name ClaudeBedrockAccess \
  --policy-name BedrockInvoke \
  --policy-document '{
    "Version": "2012-10-17",
    "Statement": [{
      "Effect": "Allow",
      "Action": ["bedrock:InvokeModel", "bedrock:InvokeModelWithResponseStream"],
      "Resource": [
        "arn:aws:bedrock:*::foundation-model/anthropic.*",
        "arn:aws:bedrock:*:'"${ACCOUNT}"':inference-profile/us.anthropic.*"
      ]
    }]
  }'
```

`ACCOUNT` holds your AWS account ID. It appears only in the inference-profile ARN, and both ARNs use `*` in the region position.